Lucas runs a nightly job that prunes old revisions of his company's skills. This morning the log shows only "400" beside a failed call, and he can't tell the cause from the status alone.

The response body says more. The Claude API's Delete Skill Version endpoint, `DELETE /v1/skills/{skill_id}/versions/{version}`, has two specific error codes, and each appears as the value of `error.details.error_code` in the response body:

- `claude_code_key_creator_not_member` (HTTP status 400)
- `organization_on_hold` (HTTP status 400)

Since both share status 400, the job has to read `error.details.error_code` to tell them apart, and Lucas should write that value to the log. These two codes are not the only possible failures. Any method, this one included, can also return the general HTTP errors, so his handler needs a fallback branch for responses that match neither code.